**Certificates**, on the page of an MCP tunnel in Claude Enterprise, lists the tunnel's certificate authorities (CAs). Each install of the tunnel stack can be tied to its entry in that list through the CA fingerprint, a SHA-256 value written as 64 hexadecimal characters. Print the fingerprint for an install and it shows which of the listed CAs belongs to that install.